**Getting an example server's UI to show in the conversation**

Suppose you added the customer segmentation example server to `claude_desktop_config.json`, saved the file, and restarted Claude Desktop so that the server connected. To see its interface, write a prompt that calls for it, such as a request to show recent customer data. What appears inline in the conversation is the server's MCP App, the interactive UI that an MCP server supplies to Claude. If the tool runs but nothing is displayed, the Troubleshoot MCP Apps guide lists what to check.